**Test plan: timing a message thread in a Claude API document-review assistant**

*Hypothesis.* A message thread, which lets each call after a conversation's first send only its new messages, lowers client-side time to first token (TTFT) for an assistant whose conversations accumulate long documents.

*Unit of measurement.* Whole conversations, run on the eval or taken from the application's own timing. A probe that fires standalone requests cannot time a thread, because each continue (a follow-up call on the thread) needs the ID of the last response.

*Precondition.* Before collecting any timings, run one conversation and read the byte size of its second request to confirm that the API accepted `thread`.

*Controls.* Prompt caching is on in both arms.

*Clock and network.* Start the timer before the request is sent, and run over the uplink that production uses. Upload is the cost that the thread removes, so a timer started later, or a different connection, hides the effect under test.

*Metrics.*
- TTFT over all calls after the first, with failed continues and retries included in the figure.
- Request bytes per call, recorded beside TTFT. Bytes vary far less than seconds, which makes them the steadier evidence.

*Choice of conversations.* A thread pays off when something heavy is left out: a long accumulated prompt, large payloads or a slow uplink. Use conversations that carry the long documents production sees. If the sample contains only short prompts, expect the outcome "can't tell", and do not read it as evidence about long conversations.